**Checklist before I script Claude Tag host allow/block rules?**

The Claude Tag API is in beta and open only to Claude Enterprise organizations. On top of its general prerequisites, working with domain entries (the rules you're describing) takes three things:

1. **An Enterprise Admin API key**, set in `ANTHROPIC_API_KEY`. It needs the `read:claude_tag` scope for reading entries and `write:claude_tag` for changing them.
2. **The Bundle's ID.** Entries belong to a Claude Tag Bundle, and you identify it by an ID that begins with `capp_`.
3. **An attachment.** Attach the Bundle to every channel or workspace where you want its entries to apply.